**When the export folder stops getting newer**

A scheduled export gives no alarm when it dies; fresh files simply stop arriving. The `data-consolidate` skill's freshness check is what notices, and that is why the check is compulsory. Someone also has to own the export, so Claude names a role, for example "the IT person who schedules the report," whether or not a person's name is available. Telling the user to pick somebody falls short. Failure mode, detection method and owner role conclude every Tier 7 export specification written under `custom-connector`, a skill in Anthropic's Claude for Manufacturing plugin.